**`client.Organization.TelemetryDestinations.New` and `List` in Anthropic's Go SDK**

`client.Organization.TelemetryDestinations.New` creates a telemetry destination for an organization in Anthropic's Go SDK (anthropic-sdk-go). It takes a context and a body of type `anthropic.OrganizationTelemetryDestinationNewParams`, sends POST /v1/organizations/telemetry_destinations, and returns `(*anthropic.TelemetryDestination, error)`. Its companion, `client.Organization.TelemetryDestinations.List`, sends GET to the same path with a query of type `anthropic.OrganizationTelemetryDestinationListParams` and returns a `*pagination.PageCursor[anthropic.TelemetryDestination]` together with an error.

```go
// body:  anthropic.OrganizationTelemetryDestinationNewParams
// query: anthropic.OrganizationTelemetryDestinationListParams
dest, err := client.Organization.TelemetryDestinations.New(ctx, body)
page, err := client.Organization.TelemetryDestinations.List(ctx, query)
```